**Design note: fingerprints in Claude API cache diagnostics**

Cache diagnostics explains prompt cache misses by comparing one request with the one before it. A comparison across requests needs something remembered from the first request, and this note describes what that is.

**What is remembered.** The API keeps a fingerprint, a lightweight record made only of hashes and token-count estimates. Raw prompt content is never part of it. The fingerprint is created for each request that includes the `diagnostics` object and is keyed by the `id` of the response.

**How it is used.** When a later request supplies that `id` in `diagnostics.previous_message_id`, the API computes the same kind of fingerprint for the new request and checks it against the stored one. The outcome is a `diagnostics` object on the response that describes the first point at which the two requests diverge.

**Limits on the stored data.** Fingerprints are held for a limited time, they are scoped to your organization and workspace, and they serve no purpose other than this comparison.

**Zero data retention.** The feature's zero data retention (ZDR) eligibility is "qualified", and restrictions apply to Covered Models. Neither your prompts nor Claude's outputs are stored. The fingerprint of cryptographic hashes and token-count estimates is retained briefly so that the next request has something to be compared against.

**What a fingerprint comparison can answer.** The check concerns request structure: it establishes whether and where two requests differ, independently of whether the prompt cache was hit. Logging or monitoring code should therefore record the `diagnostics` result next to `usage.cache_read_input_tokens`, since the two are meant to be read together.